**Q: So MCP's deprecation policy also protects the helper methods in the SDK I use, right?**

No. The policy in SEP-2596 (created 2026-04-17) applies to features of the Model Context Protocol core specification, meaning protocol messages, capabilities, transports, schema types, and normative behavioral requirements.

Three areas fall outside it. SDK-specific APIs, such as those helper methods, have an independent lifecycle. Registry policies are not covered either. The revision lifecycle of the specification document itself, with its Draft, Current and Final stages, is defined in the MCP versioning guide.

A transport or a schema type therefore moves through the policy's Active, Deprecated and Removed states, while an API that exists only in an SDK does not. SEP-2596 is a Final historical record, and the current specification and changelog remain authoritative.